**Worked example: one hiring question, seven features**

A CEO wants to know the financial impact of three senior hires. In the Claude Cookbook chief of staff notebook (Python, published September 12, 2025, configured for Claude Opus 5.5, `claude-opus-5-5`), one awaited call puts the whole agent to work:

```python
from chief_of_staff_agent.agent import send_query

result, messages = await send_query(
    "/budget-impact hiring 3 senior engineers. Save your insights by updating the 'hiring_decision.md' file in /output_reports or creating a new file there",
    output_style="executive",
)
```

The notebook, which refers to the SDK as the "Claude Code SDK", designed this request to draw on everything it had introduced:

- **Slash command:** `/budget-impact` expands to a full prompt kept in `chief_of_staff_agent/.claude/commands`.
- **Memory:** `CLAUDE.md` supplies budgets, runway and revenue as context.
- **Subagent:** the command steers the main agent to `financial-analyst`, a specialist agent with its own context.
- **Bash tool:** it runs the `hiring_impact.py` script.
- **Hooks:** they log report edits and script use under `chief_of_staff_agent/audit`.
- **Output style:** `"executive"` sets how the answer is communicated.
- **Plan mode:** available, though switched off in this call, so no plan is offered for approval.

The recorded activity log traced the work in four stages. First the main agent called Glob and Read. It then delegated to a subagent. More calls followed, to Bash and again to Read. Last came a Write call that saved the report the prompt had asked for in `output_reports`.